**Q: A teammate says we can't lose Security posture events because we removed every filter from our Compliance API Activity Feed poller and bump `created_at.gte` after each run. True?**

No. Removing filters settles which activity types you receive, but it does nothing about timing. A Security posture activity (`org_security_control_attestation_updated`) can become queryable later than the Activity Feed's usual 1-minute indexing lag, and its `created_at` is then already in the past.

Suppose your poller has advanced `created_at.gte` beyond that timestamp by the time the activity appears. Every later request asks for something newer, so the activity is never returned. A cursor that only moves forward has the same blind spot.

The remedy is overlap: re-read the last 4 hours on every run, re-read 15 days once a day, and drop any activity whose `id` you already stored.